**`desktopHome` set to `off`**

`desktopHome` is a configuration key in Claude Desktop on third-party (3P). Setting it to `off` while Code stays on gives users only Code, the embedded Claude Code interface with a graphical session manager. Code is on by default, so keeping it on means not setting `isClaudeCodeForDesktopEnabled` to `false` in the same configuration.